A pension fund lost money when a company's inflated sales figures came to light and its stock fell. Fund counsel wants to know what must be proved. The claim-chart skill in Anthropic's litigation-legal plugin bases its §10(b) / Rule 10b-5 securities fraud template on *Dura Pharmaceuticals, Inc. v. Broudo*, 544 U.S. 336 (2005) and *Stoneridge Inv. Partners v. Scientific-Atlanta*, 552 U.S. 148 (2008).

Its six baseline elements are a material misrepresentation or omission (omission actionable when there is a duty to disclose); scienter, meaning intent to deceive, manipulate, or defraud, or at minimum recklessness; connection with the purchase or sale of a security; reliance, presumed under fraud-on-the-market per *Basic Inc. v. Levinson*, 485 U.S. 224 (1988); economic loss; and loss causation, meaning the misrepresentation caused the loss. Counsel confirms this baseline against controlling law before mapping.